**Half our tooling uses an SDK, and half is shell scripts with cURL and the CLI. Where do I have to write pagination by hand for plugin lists?**

For list endpoints of the Claude Enterprise Plugins API, it splits like this:

- **Anthropic SDKs other than PHP:** the list iterators keep requesting pages while `next_page` is set.
- **CLI:** it does the same, except when you use `--format raw`.
- **PHP SDK and cURL:** you request each page yourself and pass its `next_page` as the `page` parameter.

In hand-written loops, continue until `next_page` is `null`. List plugins can return a short or empty page that is not the last one, which the automatic iterators already allow for.